Skills from MCP servers can be available in Claude Code while skills from claude.ai connectors are missing, because some sign-ins never load connectors. That is the case for API keys, Console logins, and long-lived tokens from Pro, Max, Ultra, Team, or Enterprise plans, where MCP skills are otherwise on. Three organization conditions switch the skills off entirely for those sign-in methods: zero data retention, customer-managed encryption keys, or disabled product feedback.